A QA tester files a bug against an internal admin page: a customer appears as a member of Anthropic's security program, yet every access level under it is switched off. The developer, Arjun, wonders whether the response contradicts itself.

It does not. On a Claude API user profile, the record of one end customer, `programs.cyber.status` is `active` in two cases: at least one Cyber Verification Program tier is `active`, or the profile has the program's access to earlier models. That access is not a tier. A profile that has it alone reads like this:

```json
"cyber": {
  "requirements": null,
  "status": "active",
  "tiers": {
    "a": {"status": "inactive"},
    "b": {"status": "inactive"},
    "c": {"status": "inactive"}
  }
}
```

On a response that does not report tiers, the same profile reads `active` with `tiers` `{}`. Arjun checks the individual tier when a tier is what he needs. The `programs` field is absent under `user-profiles-2026-09-04` and earlier beta headers.